**One delete call isn't enough for a draining bucket**

Plan on several calls when deleting Anthropic's record (the External Storage) of a `draining` Amazon S3 bucket in Enterprise Frontier Safeguards (EFS), a beta feature. Your opening Admin API call fails with a 400 and `external_storage_in_use`, so fetch the record next. Where removal hasn't begun, act on the error message. Where it has, there's no reversing it: retry at intervals of a few minutes, allow roughly 30 minutes for success, and go to your Anthropic account team once an hour of refusals has passed. The field that separates the two cases is `status.removal_started`.